**Cleanup question: I want to pull the instructions out of `messages[0]` for Claude conversations already in progress. Removing text isn't rewriting, is it?**

For preserved thinking it is. Moving text out of a running conversation's opening message is the break `first_message_rewritten`, with kind `blocks_modified` or `blocks_removed`. The Claude API's prefix check requires everything before a replayed `thinking` block to be unchanged. The same break occurs when the opening user message carries context rebuilt from live state, such as environment details, instructions or a session date.

Announce context once and freeze it. When it changes, append a message describing the delta. One exception on placement: a file or stored memory the user wouldn't expect Claude to trust goes only in a `tool_result` block, its first version included.